`document` blocks and `text` blocks with `citations` each have a forbidden location on Claude API version `2026-10-21`. The API answers 400 `invalid_request_error` when it finds either of these:

- a `document` block placed directly in an `assistant` message
- a `text` block whose `citations` are non-empty in a `user` message

The roles are opposite in the two rules: the first concerns assistant turns and the second concerns user turns. Both are parameter-validation errors tied to this API version, and resending the same `messages` array will not clear them.